To diagnose an unexpected error from a helper call in a Zoom Video SDK React Native app, a developer can map and log the error enums so that each failure is identifiable. Two conditions need checking as well: whether the call's in-session preconditions hold, and what permission state the mobile OS currently reports. These steps are listed under "Helper methods return errors unexpectedly" in the "Common Issues" guide of the Zoom plugin's video-sdk skill, in anthropics/knowledge-work-plugins.